**What a container upload block depends on**

A container upload block points a Claude Messages API request at an input file that an Agent Skill should work on. It relies on an earlier step: the developer uploads the file through the Files API before sending the request. With the upload done, the block references that file in the request, which also lists the Skill in `container` and includes the code execution tool that every Skill requires.